Picture a Claude Enterprise tenant with some workload organizations on claude.ai and others on Claude Console. Turning on the Compliance API once reaches all of them, because enablement happens above them and cascades. The level where it happens also centralizes identity, SSO and SCIM for the tenant. It is called the parent organization, each tenant has one, and the workload organizations under it are its linked organizations.